**Q: Our Claude Desktop profile still uses `isDxtSignatureRequired`. Earlier notes said only signed extensions would load once old keys went away, so we're safe?**

No. Claude Desktop v2.37337.1 (2026-10-13) removed three managed-configuration key names as a breaking change, and the outcome differed from those earlier notes for third-party deployments. An old name became an unrecognized key: its setting no longer applies and no deprecation notice appears. Unsigned extensions load and, on standard deployments, extensions are allowed and the extension directory shows. Set each replacement to the same value:

- `isDxtEnabled` becomes `isDesktopExtensionEnabled`
- `isDxtSignatureRequired` becomes `isDesktopExtensionSignatureRequired`
- `isDxtDirectoryEnabled` becomes `isDesktopExtensionDirectoryEnabled`